**Mocking API responses for unit tests. Do I need a fixture where `pause_turn` asks my code to execute a tool?**

Skip that fixture, because the Claude Messages API never produces it. Whenever Claude stops to call a client tool, meaning a tool that your code runs, the stop reason is `tool_use`. That holds even when a server tool call is waiting in the same response.

`pause_turn` has a different cause: the server-side loop running server tools such as web search reached its iteration limit, 10 per request by default. Two fixtures cover these cases. In the `tool_use` one, your code runs the tool and returns `tool_result` blocks. In the `pause_turn` one, without the Resumable Messages beta, it sends the assistant content back with no user message after it.